**Progressive tool discovery in MCP: how it works**

Progressive tool discovery is a Model Context Protocol (MCP) host pattern that keeps tool definitions out of the model's context until they are needed. It has three parts:

- The host fetches tool definitions with `tools/list`, as it normally would, but defers injecting them into the model's context.
- The host gives the model a lightweight meta-tool, `search_tools`, which is a tool for finding other tools.
- The host loads full definitions into context only as needed.